**Why an imported chat mentions a file that isn't there**

After history moves from claude.ai to Claude Desktop running in third-party (3P) mode, a chat can still contain a message about an attachment while the attached file is missing. Files uploaded to project knowledge are absent as well. Switching from **Choose a downloaded file** to **Sign in to claude.ai**, or the reverse, changes nothing. The cause is claude.ai's security policy that keeps these file contents out of any export a member makes of their own data.